Anthropic's content controls for Claude come in two kinds, divided by who is asking. A site owner can control what shows up in Claude outputs that use web search. A Claude user, or any member of the public, can report problematic content, whether another user shared that content publicly or it arrived in a Claude output the person received. Each type of concern has its own reporting instructions, so the right route depends on whether the person owns a website or has come across content they find problematic.